**Q: I've used plenty of status-report tools, and I usually end up feeding them my notes. With the standup command in the Slack plugin for Claude Code, do I pass in a channel or a list of what I worked on?**

Neither. `/slack:standup` takes no argument, so the whole command is:

```
/slack:standup
```

It generates a standup update based on your recent Slack activity. That sets it apart from the other four commands in the Slack plugin, which is kept under `partner-built/slack` in Anthropic's knowledge-work-plugins repository. `/slack:find-discussions` and `/slack:draft-announcement` each expect a topic, `/slack:summarize-channel` expects a channel name, and `/slack:channel-digest` expects a comma-separated list of channels.